Finding a worker credential in an environment file, where it should never have been stored, is grounds to act at once in a self-hosted Claude Managed Agents (beta) deployment. Anthropic cannot tell you whether the credential was compromised; the most it can do is detect usage patterns that look anomalous. When the credential in question is the environment service key, `ANTHROPIC_ENVIRONMENT_KEY`, and you suspect it leaked, revoke it immediately and generate a new one. The proper home for the replacement is a secrets manager.